Phase 1 and Phase 2 open the five-phase agent playbook of Anthropic's forward deployed engineering (FDE) team. Phase 1, Prioritize, settles three questions: whether the work is agent-shaped, whether it is worth building, and whether the organization is ready to build it. Phase 2, Discover and design, runs discovery on how the work is done today. It also produces the design of the agent architecture, the agent platform, and the acceptance criteria.